**Q: My repo has way more matching files than `Glob` returned. It stops at 100. Bug?**

It is a limit rather than a bug. The `Glob` tool in the Python Agent SDK, which matches files against a glob pattern, cuts its results off at 100 files and sets `truncated` to True when that happens.

To see how many files matched before the cut, read the optional `totalMatches` key together with `countIsComplete`. When `countIsComplete` is False, `totalMatches` is only a lower bound and the real number may be higher. Both keys require Claude Code v2.1.191 or later.

```python
# output is the Glob tool's output dict
if output["truncated"]:
    total = output.get("totalMatches")
    exact = output.get("countIsComplete")
```